**Retention rules for Claude's legacy memory**

Legacy memory in Claude, still used by a small number of Team and Enterprise organizations, is retained according to existing chat data retention policies. Deleted conversations are removed from the memory synthesis, the summary of key insights that Claude builds from chat history. Memory is updated within 24 hours when conversations are created, modified or deleted. Data exports include all memory data. Enterprise data retention policies also apply to chat search and to incognito chats.